A student on the Solvely learning platform can change input values and shift a supply-demand curve, handling an abstract concept directly instead of reading about it on a static page. Anthropic's case study of Solvely.ai gives this as an example of the platform's interactive visualizations, in which variables can be manipulated. The visualizations are generated in real time by Claude Sonnet.